**Do visit days in the overview diagram need to match the visit table? NIH/FDA protocol template, the one in `anthropics/healthcare`.**

Yes. The NIH/FDA clinical trial protocol template included with Anthropic's `clinical-trial-protocol` skill says the time points indicated in the Section 1.2 Schema, the study's overview diagram, should correspond to the time points in Section 1.3, Schedule of Activities, which lists the procedures done at each visit. The template illustrates this with "Visit 1, Day 0; Visit 2, Day 30 ± 7". If your schedule places Visit 2 at Day 30 ± 7, the diagram should show Visit 2 at that same time point.